**The model menu on Bedrock in VS Code's new look**

The model menu in the new look of Claude Code in VS Code changed for Bedrock users in version 2.1.334 (December 1, 2026). An application inference profile ARN, the full identifier of such a profile, began appearing in the menu as a model family or as a short ID. The complete ARN remained available in the tooltip.